**Q: Our TypeScript codebase has a terminal tool and a web dashboard, both showing streamed Claude API output. Can the display logic be identical in both?**

It's better to let it differ by target. In the terminal, always flush output: pass each text delta to `process.stdout.write()` so that it displays immediately.

```typescript
stream.on("text", (delta) => process.stdout.write(delta));
```

Here `stream` is the object returned by `client.messages.stream()` in the Anthropic TypeScript SDK, and the `text` event supplies each new piece of text. For the dashboard, consider holding a few tokens in a buffer and rendering them together. Touching the page on every single delta can produce excessive DOM updates, which the small buffer avoids.